Judgment, strategy, and whatever can be learned only by watching a skilled person do the work remain for the clinic professor to teach. An automated walkthrough handles a narrower share of a new law student's introduction to the clinic, namely procedures and tools, and the professor's own orientation still takes place. That walkthrough is the `/ramp` skill of the legal-clinic plugin in Anthropic's claude-for-legal repository.